Markdown headers and bullets are the recommended structure for a Claude Code CLAUDE.md file, the plain-text file of persistent instructions that Claude reads at session start. Put related instructions together under a header and list them as bullets, for example build commands in one group and naming conventions in another. Claude finds organized sections easier to follow than dense paragraphs of text.